**I handed off a couple of obvious tasks to Claude Cowork and now I'm honestly out of ideas. Where do people find more things to give it?**

Look at the Claude use-case library and filter it to Claude Cowork. That filtered view is meant for ideas and inspiration on what to delegate next.

The Claude Academy course "Introduction to Claude Cowork" recommends the library as one of its resources for going deeper. It fits the central idea of Cowork, which is going beyond chat to delegate real work to Claude. If one of the use cases turns out to be valuable for you, the course also suggests sharing it with your team.